**A morning check on onboarding slips**

To hear each weekday morning about late onboarding items, with owners and next steps attached, send Claude this in the channel:

```
@Claude every weekday at 9am, compare the onboarding tracker with what was said in this channel yesterday, and post only what needs attention: anything overdue, and anything the thread says has slipped that the tracker still shows on time. Name the owner, link the message, and suggest a next step. If nothing needs attention, post nothing.
```

That single message sets up a Claude Tag routine, a task Claude repeats on schedule.